Setting up a new data room, a paralegal faces a long list of chores: lay out the folders, bring in the people who need access, read through what has been uploaded, and keep an eye on what happens in the project. He would rather describe these jobs in ordinary sentences and stay in one place while doing them. The Ideals plugin in the Claude marketplace is aimed at that. According to its listing, the plugin lets users run their Ideals data room from Claude through natural conversation: building project structures, managing users, searching and summarising documents, tracking project activity, and more. The listing also says this happens without switching tools and with "no compromises on security." That security statement is the listing's own claim. The listed tools that match his chores include create_folders, add_users_to_project, get_document_summary and get_activity_logs.